`MessageContentAggregator` collects streaming events in the Claude API C# SDK while the application reads them, so one pass provides both the events and the final `Message`. Create the aggregator, pass it to `.CollectAsync(aggregator)` on the stream from `CreateStreaming`, and iterate. After the loop ends, `aggregator.Message()` returns the assembled message.

```csharp
var aggregator = new MessageContentAggregator();
await foreach (RawMessageStreamEvent streamEvent in client.Messages.CreateStreaming(parameters).CollectAsync(aggregator))
{
    // handle streamEvent
}
Message message = aggregator.Message();
```